**Getting time to present MCP authorization work**

Suppose you have a prototype for Model Context Protocol (MCP) authorization and want reactions to it. Write a short request saying what the subject is, how many minutes you need, and whether you want feedback, a decision or simply awareness. No special standing is required to ask. Post it as a reply to the agenda thread that a facilitator starts in `#auth-ig` before each meeting; the facilitators of the MCP Authorization Interest Group agree the final agenda and allocate slots in advance of the Auth IG Call.